**Troubleshooting external keys in the Claude API (beta)**

An external key config is the record that `POST /v1/organizations/external_keys` (Create External Key, beta) creates for a key held in an outside KMS.

**The create call returns HTTP 400 or 403.** Read `error.details.error_code` in the response body. This endpoint has two codes of its own: `user_profile_not_found`, with status 400, and `sandbox_egress_restricted`, with status 403. It can also return any of the general HTTP errors.

**The key will not attach to a customer's Workspace.** Look at the key's `user_profile_id`. If it is null, the key was created without a user profile (the record that represents one of your customers), and such a key fits only a Workspace that has no user profile. The profile cannot be added afterward. Leaving the field out is meant for your organization's own key and never for a customer's.

**The config shows `attachment.type` as `"attached"`, yet no live workspace uses it.** The `attachment` field reports whether any workspace encrypts its data with the config, and it counts archived workspaces as well as live ones. An archived workspace's data remains encrypted under the config. Only deleted workspaces are left out of the count.

**The config exists, but nothing is encrypted with it.** Check for `attachment.type` equal to `"unattached"`. The encryption path uses attached configs only. An unattached config is inert, and it can be deleted if it is not needed.